**Two credentials on one Go request**

With `ANTHROPIC_API_KEY` set in the environment, a Go client that adds `X-Api-Key` for a proxy also sends the environment's key, which the Anthropic Go SDK for Claude API version `2026-10-21` places in `Authorization`. A second option removes it:

```go
client := anthropic.NewClient(
	option.WithHeader("X-Api-Key", apiKey),
	option.WithHeaderDel("Authorization"),
)
```

Note that your header never appears on requests made by `environments.WorkPoller` or `environments.EnvironmentWorker`, which receive a key of their own. The option that prevents the extra key is `option.WithHeaderDel`.